**Copying a tool's transcript label into a Claude Code deny rule**

Suppose you see a tool's label in the Claude Code transcript and paste it into a deny permission rule. Where that label isn't the tool's canonical name, the deny rule has no effect on the tool, just as a typo like `Bsh` has no effect on Bash. Claude Code flags this with a warning that the rule matches no tool. What the rule needs is the tool's canonical name, which you can find in the tools reference.